**Timing a launch announcement to the listing going live**

Sofia in developer marketing wants to send her announcement once the company's MCP (Model Context Protocol) server entry is actually public. So far she has been messaging an engineer every few hours to ask.

That engineer can watch Anthropic's Compliance API instead. Its activity feed, `GET /v1/compliance/activities`, logs `mcp_directory_server_published` when the organization publishes its approved MCP directory listing.

```
GET /v1/compliance/activities?activity_types[]=mcp_directory_server_published
```

The activity holds two fields about the listing: `mcp_directory_server_id`, its tagged ID, and `mcp_directory_server_name`, its display name. The name makes a readable alert for Sofia without any lookup, while the ID ties the event to earlier activities for the same listing. The script should page through the feed until `has_more` is `false`, because a page may hold fewer than `limit` activities even when more remain.